`pyvar-derivatives` is the skill included in Pyvar Derivatives, a plugin in the Claude marketplace on claude.com. According to the plugin's listing, the skill runs pyvar's 62 derivatives-pricing functions, and it runs them on the live pyvar.com API. The listing shows `pyvar-derivatives` under the heading "What's included" and labels it as a skill.